By midday, Dele has a dozen browser tabs open. He runs a two-person phone accessories business that sells on TikTok Shop and other channels, and much of his time goes to repeating tasks by hand and jumping from one dashboard to another.

This is the complaint that the Claude marketplace listing for AfterShip Channels for TikTok Shop speaks to. The listing says: "Get more done across your selling channels with less manual work and fewer tool switches." That is the listing's own claim about the plugin. The listing also says that the plugin brings multi-channel commerce and affiliate operations into Claude, covering product publishing to TikTok Shop, syncing of inventory, orders and fulfillment, shop performance tracking, creator discovery and outreach preparation. Dele can try it through the "Add to Claude" button on the listing.